Printing the whole membership of a Claude Enterprise organization from Python takes no hand-written paging logic. A plain `for` loop over the result pulls page after page, starting with the most recently added people, and each member comes with an `id`, `email`, `name`, `role` and `added_at`. The method behind this is `client.organization.users.list` on an `anthropic.Anthropic()` client, which calls the Admin API. Its `limit` argument is a page size, so the loop here can run past 20 members.

```python
client = anthropic.Anthropic()

users = client.organization.users.list(limit=20)

for user in users:
    print(f"{user.email}: {user.role}")
```